An `ant` request can fail over a nonexistent or logged-out profile even though `ANTHROPIC_API_KEY` is exported. From Anthropic CLI 2.17.0, the key, `ANTHROPIC_AUTH_TOKEN` and `ANTHROPIC_BASE_URL` are all set aside in this situation, and only a credential passed by `--api-key-stdin` or `--auth-token-stdin` avoids the failure. The trigger is `--profile <name>`. Using `ANTHROPIC_PROFILE` does not set the three variables aside, and `ant beta:worker` pays no attention to `--profile`.